**Does a 4.6 model ID end in `-v1`?**

It depends on the family. On Amazon Bedrock, Claude Sonnet 4.6 is `anthropic.claude-sonnet-4-6`, which stops at the version number just as `anthropic.claude-opus-4-7`, `anthropic.claude-fable-5-2` and `anthropic.claude-haiku-5-5` do. That suffix-free shape is the common one. One 4.6 model does carry the suffix, as this line from a Java SDK request shows:

```java
.model("global.anthropic.claude-opus-4-6-v1")
```

After the `global.` prefix comes `anthropic.claude-opus-4-6-v1`, the base model ID of Claude Opus 4.6.